Before sending Claude API requests with credentials from the `ant` CLI, a developer may want to be sure which organization and which workspace the login belongs to. The CLI can confirm both from the terminal. The check is a subcommand in the same `ant auth` group as `ant auth login`, and it is called `ant auth status`.